**Control-character escaping in the MCP Inspector TUI**

The MCP Inspector TUI, the Inspector's terminal interface, escapes terminal control characters in everything it displays from a Model Context Protocol server and shows them as visible text. This covers names, descriptions, results, resources, and error messages. The effect is that a server cannot rewrite your terminal through the content it sends.